**How can I tell which identity `ant` is going to use before I run something important, and when my login runs out?**

Run `ant auth status`. In Anthropic's `ant` CLI, several credential sources compete (an API key, an auth token, a named profile, cloud platform settings, the active profile on disk) and the first match wins. This command shows which source and which profile won. The output also includes an `expires` time and the `Config dir`, the folder where `ant` keeps its profiles.

```sh
ant auth status
```

Treat it as something to read. The command reports status only, so a script shouldn't use its exit code as a health check, for instance as a gate before a deploy step.